# Questions About Controlling the iOS Simulator in Claude Desktop

The iOS Simulator pane in Claude Desktop's Code tab is where Claude runs and tests an iOS app. Administrators on Team or Enterprise plans can restrict it in several ways.

**Can the whole feature be removed for an organization?**
Yes, if the **Mobile simulators** toggle appears at https://claude.ai/admin-settings/claude-code. It turns off both the pane and Claude's simulator tools. The same console has the **Desktop** toggle for access to Claude Code in the app, and toggles for **Cloud sessions** and **Remote Control**.

**Can developers keep the pane while Claude loses control of it?**
The managed setting `disableMobileSimulatorTools` does that. Claude can no longer control or capture devices, and a developer's own taps still work. Write the JSON boolean `true`, because the string `"true"` has no effect.

**Managed settings require the sandbox. How do Claude's simulator tools stay on?**
Set `allowMobileSimulatorToolsOutsideSandbox` to the JSON boolean `true` in every place where the sandbox is required. Claude Desktop v5.1231.0 or later is needed.

**Server-managed settings allow the tools, so why are they off on one computer?**
From Claude Desktop v4.4212.0, turning the tools off with `disableMobileSimulatorTools` in a computer's highest-ranked MDM (device management) policy or managed settings file keeps them off on that computer, whether server-managed settings allow them or leave the key unset. Removing the value wherever it was set turns them back on. The rule also covers `browserExternalPageTools` and `disableBrowserExternalNavigation` from that version, and `disableRemotePreviewScripts` from v5.1231.0 for the Browser pane. A user-level `HKCU` registry value shouldn't be used for it.